**Cataloguing 450 stamps in one go**

Anselm's collector app should compare 450 stamp scans, saved as TIFF, for duplicates. Dragging them into claude.ai fails, since it allows 20 images per turn.

The Claude API accepts up to 600 images per request, or 100 for models with a 200k-token context window. On such a model, he must split the job. Claude supports JPEG, PNG, GIF, and WebP, so the TIFFs need converting.

Above 20 images, a lower per-image dimension limit applies to every image in the request, and violations return an `invalid_request_error`. Keeping both dimensions at or under 3,000 px stays within it on all platforms.

Size limits apply too: 10 MB per image (base64-encoded) and 128 MB per request on the first-party Claude API, and 5 MB per image on Amazon Bedrock. Uploading with the Files API and referencing each `file_id` keeps payloads small, though many large images can still fail before 600.